**A side search that swamps the main conversation**

While building a checkout page, Femi asks Claude Code to find every use of a deprecated date library. Dozens of file contents pile up in the session, and his checkout work now shares space with material he will never need again.

A subagent is the right tool for the search. Subagents in Claude Code run their own loops in isolated context and return summaries. They suit work that doesn't need the full conversation context, and hunting for library usage requires nothing from Femi's checkout discussion.

Either Femi or Claude can spawn a subagent on demand for a task. Because its context is isolated from the main session, the file reads happen there and don't bloat the main conversation, which receives the summary.